**Q: Where are the actual numbers? I've loaded `anthropic_rate_limits` with the Anthropic Terraform provider and want things like requests per minute.**

Look in each item's `limits` list, which holds the limiter values for that rate-limit group. Every element has two read-only attributes. The `type` string names the limiter type, for example `requests_per_minute` or `input_tokens_per_minute_cache_aware`. The `value` number is the configured limit for that limiter type.

This output picks out one limiter type for each entry:

```hcl
data "anthropic_rate_limits" "all" {}

output "requests_per_minute" {
  value = { for item in data.anthropic_rate_limits.all.items :
    item.id => [for l in item.limits : l.value if l.type == "requests_per_minute"] }
}
```